**The vendor's short ingest URL bounces to a regional host. Which of the two should go in my Claude OpenTelemetry destination?**

Enter the regional one, the URL at the end of the redirect. The Claude API doesn't follow redirects when it delivers spans, so the short URL produces the delivery error "Redirect (status 3xx)". A `3xx` redirect also makes the API disable the destination, and spans dropped while it is disabled aren't sent later.

If that has already happened, replace the URL with the one the endpoint redirects to. When the host of the **OTLP endpoint URL** changes, enter the header values again, and give any **Traces endpoint URL** the same new host or clear it. Then click **Send test** and **Enable**.